A night-shift nurse gets home at seven in the morning and wants to add oat milk to the shopping list, check what she planned to cook on Thursday, and move a dentist reminder. She would rather ask Claude than open each list herself, and she wonders whether Claude can only read her information or also change it.

If she keeps these things in Beckett, a plugin in the Claude marketplace, the plugin's listing gives the answer: "Claude can find and update any of it." According to the listing, "it" covers everything Beckett holds: notes, tasks and reminders, calendar, grocery lists, recipes and meal plans, watchlists, birthdays, and habits. Looking up Thursday's dinner in her meal plan is a matter of finding, while adding oat milk to the grocery list and changing the dentist reminder are updates. Beckett's listing puts both kinds of request within Claude's reach.